**Isn't accepting the Platform Zero Data Retention terms just paperwork that gets us the list?**

It does get you the list, but it has a second effect. Anthropic's eligibility list, which a platform uses to check which of its customers ("end customers") can have zero data retention (ZDR), becomes available only after your company accepts those terms. Accepting them too early, though, can give ZDR to end customers who aren't eligible, and on the models the check covers those customers must stay on standard data retention. Read Anthropic's guidance titled "Separate eligible traffic" before anyone accepts. If you offer ZDR from more than one organization, separate the traffic in all of them first.